**Skills in the NVIDIA FLARE plugin for Claude**

The NVIDIA FLARE plugin in the Claude marketplace lists six skills under "What's included":

- `nvflare-autofl`
- `nvflare-autofl-report`
- `nvflare-convert-huggingface`
- `nvflare-convert-lightning`
- `nvflare-convert-pytorch`
- `nvflare-diagnose-job`

Each name starts with `nvflare-`, which matches NVFLARE, the short form of NVIDIA FLARE used in the skill descriptions. The rest of each name indicates the task: Auto-FL optimization, Auto-FL reporting, code conversion, or job diagnosis.